How does a token say which tool server it is meant for? A developer at a campsite booking site hit this question while wiring agents to a pitch-availability server that refuses tokens addressed elsewhere.

Her agents run on self-hosted Claude Managed Agents, and Keycloak issues tokens after accepting the workload authorization grants that the deployment signs. The answer is set on each client scope, the Keycloak object named after one of the MCP server's scopes:

* **Settings** tab: turn on **Include in token scope**.
* **Mappers** tab: add an **Audience** mapper with the MCP server's URL in **Included Custom Audience**.

If the realm has an introspection client, which exists only when the MCP server introspects tokens, the client scope gets a second **Audience** mapper. That one names the introspection client in a different field, **Included Client Audience**. She repeats this for every scope, including ones added later.